Two kinds of incident can pass without any encryption key notice from Claude API organization webhooks (beta). In one, customer-managed keys at several organizations go bad at roughly the same moment. The fault might lie with Anthropic or a cloud provider, and you could miss the emails along with the events. In the other, your own key management service is down or timing out, which isn't treated as a refusal. Either way, `external_key.failed` and `external_key.recovered` might both be absent.